**The "AI Policy Check" from policy-monitor**

"AI Policy Check" is the title of the report that the `policy-monitor` skill (`ai-governance-legal` plugin, anthropics/claude-for-legal) produces in direct query mode, when a user describes a proposed AI practice. It opens with a bottom line and continues through what's covered, what's missing, what conflicts, the use case registry and timing. Every missing item quotes the current policy or says "Silent", explains why the gap matters for a legal, reputational or expectation reason, and offers suggested language for a named section.

```markdown
# AI Policy Check: [Proposed practice in one line]

**Bottom line:** [POLICY UPDATE REQUIRED / ADVISABLE / NO UPDATE NEEDED]
```